The plan brief of the math-proof plugin's siege skill names three occasions on which the judge appends to the claims ledger, the numbered record of PROVED, REFUTED and OPEN claims. Every load-bearing claim that the round settled or opened gets a line. Any claim whose status changed gets a new line, and the newest line for a claim supersedes older ones. Anything now known to be wrong gets a RETRACT line.